A developer who wants Claude through a Google Cloud project has two routes, and they differ in who runs the service. If Anthropic runs the Claude API for the project, the offering is Claude Models on Google Cloud (Anthropic managed). If Google runs the Claude models as one part of its Agent Platform, the offering is Claude Models on Google Cloud (Google managed).